**How do I get Claude Tag to alert our on-call rotation?**

*I told Claude to put the on-call handle in its Slack message. The handle was right there in the text, yet nobody's phone buzzed.*

The wording of the request matters here. A Slack user group, such as an on-call rotation, is alerted only when it is actually mentioned. If Claude writes the group's @handle as plain text, Slack notifies no one, and asking Claude Tag merely to include the handle can produce exactly that. Ask it to notify the group instead, for example by saying "notify the on-call group." Claude then mentions the group, and Slack delivers the notification to its members.